A final `stop_reason` of `"refusal"`, on a Claude API request that set the beta `fallbacks` parameter, means the whole chain refused: the fallback model is able to decline too. For that reason, TypeScript code treats `response.model` as the serving model only when a fallback ran and the response did not end in a refusal:

```typescript
const fallbackRan = (response.usage.iterations ?? []).some(
  (entry) => entry.type === "fallback_message",
);
if (fallbackRan && response.stop_reason !== "refusal") {
  console.log(`Served by ${response.model}`);
}
```